`path_prefix` is a parameter of `client.beta.memory_stores.memories.list` that scopes a listing of a Claude Managed Agents memory store (public beta), the cross-session collection of text files addressed by path. The value should end in a trailing slash. With `"/notes/"`, the listing matches `/notes/a.md` and leaves out `/notes_backup/old.md`. In the Python SDK:

```python
for m in client.beta.memory_stores.memories.list(store.id, path_prefix="/notes/"):
    print(m.path)
```